API reference, SDK documentation and best practices for the Messages API and for Claude Managed Agents (beta) are available to Claude in one open-source package. With it, Claude works from detailed, up-to-date information while helping to build an application on either of those two Anthropic surfaces. The package takes the form of an Agent Skill, and its name is `claude-api`.